The Epilepsy Foundation's Chief Technology and Innovations Officer, David-Alexandre Jost, told Anthropic what he wants the nonprofit to be as it adopts Claude. He described an organization where "AI helps us do more of the work that matters." His goal had a second half: the Foundation should stay confident that whatever it puts in front of its community is both valuable and accurate. He presented this as an aim for the organization.